**Q: I'm on Pro, and a coworker says the Claude Code feature that runs lots of agents from a script is only for higher tiers. Is that true? My team also uses Bedrock.**

Your coworker is mistaken. The feature is called dynamic workflows: JavaScript scripts that Claude writes to orchestrate many subagents in the background. Every paid plan has them, Pro included. Pro has one extra step, which is switching them on. Open the Claude Code settings with this command and enable the Dynamic workflows row:

```text
/config
```

Your team's setup is covered as well. Besides paid plans, dynamic workflows work with Anthropic API access and on Amazon Bedrock, Google Cloud's Agent Platform, and Microsoft Foundry.